**Questions and answers on running Zoom Rivet integrations**

The answers below come from the Rivet SDK runbook in the partner-built Zoom plugin, found in Anthropic's `anthropics/knowledge-work-plugins` repository. They concern server-side Node.js apps built on `@zoom/rivet`.

*What should a long-lived integration store?*
The runbook says to persist OAuth tokens and state.

*What happens when the same event shows up twice?*
Retries and duplicates are the reason the runbook asks for idempotency in event handlers. An idempotent handler produces the same result whether it processes an event once or several times.

*Why would an OAuth install fail?*
The runbook's decision tree offers two explanations. One is a mismatch in the redirect URI or the state store. The other is a receiver mode that is not supported.

*Why do several Rivet modules in one app collide?*
Duplicate ports are one listed cause, and shared env keys that are incorrectly mapped are the other.

*Where should a developer look when a Lambda flow misbehaves?*
Either the receiver type is mismatched or `webhooksSecretToken`, the credential used for webhook verification, is missing.

*What does an upgrade of `@zoom/rivet` call for?*
All module constructors and options are to be revalidated each time. If module or type names change, the runbook says to keep compatibility shims. The changelog should be reviewed version by version, covering the whole path from the current deployment to the target.